**Q: We run a Claude apps gateway. Does client OpenTelemetry always pass through the gateway's relay, and can we see who sent it from Claude Desktop?**

It doesn't always use the relay. Claude Code 2.1.265 (September 8, 2026) changed Claude apps gateway sessions to export OpenTelemetry directly to a collector when the gateway's managed settings name one in `OTEL_EXPORTER_OTLP_ENDPOINT`. Sessions without a named collector still use the relay, so the route depends on whether that value is set.

On identity, the same release added `user.email` and `user.groups` to the telemetry that Claude Desktop and Cowork send through a Claude apps gateway. This brought them in line with terminal sessions, so both attributes appear for Desktop and Cowork as well.